Requests from a server-side HTTP client are normally unaffected by the Claude API's restrictions on browsers: they don't need the `anthropic-dangerous-direct-browser-access` header, and the settings that block browser requests, such as Legacy zero data retention, don't reach them. Both restrictions hinge on a header that browsers attach and server clients usually omit. That header is `Origin`, and a request without it is subject to neither.